A meal kit company is ready to set up its own Amazon S3 bucket for the recipe-writing tool that it licenses, and it asks the vendor what to run. The vendor's developer starts assembling a command by hand, hunting for two identifiers to paste in.

That work is already done in the **Connect storage** dialog box. For a customer-held bucket under Enterprise Frontier Safeguards (EFS) on Claude Platform, the dialog box has a Create in AWS step, and its file is the only one that the customer runs. The commands in that step already carry the vendor's organization ID and the meal kit company's user profile ID.

The developer drops the hand-made command and points the customer to that step's file. The CloudFormation template and Terraform file printed in Anthropic's documentation are review copies, and a setup made from them fails **Test setup**.